**athletedata: a fitness plugin for Claude**

The Claude marketplace on claude.com lists a plugin named athletedata. Its listing calls it "Your AI fitness coach inside Claude" and names the intended audience: runners, cyclists, triathletes, HYROX athletes and strength athletes.

The plugin's central function is connection. According to the listing, athletedata links Garmin, WHOOP, Oura, Apple Health and 40+ apps, so that Claude can analyse a user's training, sleep and HRV (heart rate variability) and send workouts straight to the user's watch. The longer description names fourteen services: Garmin, WHOOP, Oura, COROS, Polar, Suunto, Apple Health, Withings, Hevy, intervals.icu, TrainingPeaks, Wahoo, Zwift and MyFitnessPal. It adds that 30+ more apps are also connected. The stated result is that Claude has one place to read an athlete's training and act on it.

Those two verbs, read and act, describe the two halves of the plugin. On the reading side, the user asks about training in plain language, and the listing says that Claude answers from that user's own numbers. The answers cover training load, fitness, fatigue and form, together with how each of these is trending. A cyclist who has connected Garmin and Oura, for instance, could ask how fatigue has been trending and, by the listing's account, receive a reply drawn from personal data. On the acting side, the headline example is the delivery of workouts to a watch.